**Q: I wrote a script that parses `warnings` out of the hillclimb `state.json`, and the key is never there. I thought adapter warnings got saved with the report?**

They aren't saved. In the hillclimb tooling, three fields are adapter diagnostics that exist only in memory:

```ts
warnings?:    string[],
errors?:      string[],
trace_stats?: object[],
```

The adapter's `load()` returns them so that `build-report.mjs` can print them to stderr, under `--check` only. `build-report` strips all three before it writes `state.json` or `report.html`, because they can carry absolute paths and filesystem error text. To see the diagnostics, run `build-report.mjs` with `--check` and read stderr instead of parsing the output files.